# Commit log: migrating a Java module to Claude SDK v3

These commit messages record one module's move from v2 to v3 of the Claude Java SDK (API version `2026-10-21`), where the message type `MessageParam` was split by role.

**1. Replace `MessageParam.Content` with `MessageContentParam`**
The content class is top-level in v3. `MessageParam` itself went from one class with `role` and `content` to a union of `UserMessageParam`, `AssistantMessageParam` and `SystemMessageParam`. `BetaMessageParam` follows the same scheme with `Beta`-prefixed names. Outgoing JSON is unaffected, apart from `role` preceding `content` in a beta system message.

**2. Rename block accessors on the content class**
`ofBlockParams`, `blockParams()`, `isBlockParams()`, `asBlockParams()` and the visitor method `visitBlockParams` now say `ContentBlockParams` where they said `BlockParams`, for example `asContentBlockParams()`. Beta code had `BetaContentBlockParams` in that position and gets the same new wording.

**3. Pass text blocks straight to system messages**

```java
// v2
builder.addSystemMessageOfBlockParams(List.of(ContentBlockParam.ofText(textBlock)));

// v3
builder.addSystemMessageOfBlocks(List.of(textBlock));
```

A system message's blocks are `TextBlockParam`, so the `ContentBlockParam` wrapper is dropped. System content has a dedicated class, `SystemMessageParam.Content`, and `addSystemMessage` now takes it.

**4. Update the beta system message path**
`addSystemMessageOfBetaContentBlockParams` is also `addSystemMessageOfBlocks` in v3. Beta blocks have the type `BetaSystemMessageParam.Content.SystemMessageContentBlock`, whose factory methods are `ofText`, `ofToolAddition` and `ofToolRemoval`.

**5. Revert unnecessary edits to helper calls**
An earlier pass touched lines that were already valid. `addUserMessage`, `addAssistantMessage` and `addSystemMessage` with a `String` argument are the same in v3, as are `addMessage` with a `Message` or a `MessageParam`, and `Message.toParam()`. Those lines are back to their v2 form.